Credentials for MCP tunnels in Claude Enterprise do not last indefinitely. Each has a set lifetime, and the tunnel feature also has maximums. Connect tokens and setup tokens are two of the tokens that a tunnel deployment uses. Anthropic groups the credential lifetimes and the maximums in one reference called "Limits and credentials," while a separate guide, "Expiry and renewal," helps operators track when tokens and certificates expire.